An application that tracks individual memories in Claude Managed Agents (beta) can't rely on webhooks for them: neither memories nor memory versions produce webhook events. When a whole memory store is removed, its memories and their versions are removed along with it, and one event signals all of that. Don't try to fetch the store afterward, since nothing is left to retrieve; accept the notification as the last word. That single event is `memory_store.deleted`.